When a check of a GitHub-hosted plugin marketplace comes back with HTTP 403, the place to look in the response body is `error.details.error_code`. For Validate Plugin Marketplace Repository, a Plugins API endpoint limited to Claude Enterprise organizations, the endpoint-specific value listed with status 403 is `sandbox_egress_restricted`. Error handling should still allow for the API's general HTTP errors, since those remain possible on this call as well.